Hana leads a QA team that is building a desktop test harness around the computer toolset of the Claude Messages API. She needs a checklist of every keyboard, mouse and screen action the harness could be asked to carry out. The union `ComputerToolUseBlock` supplies it, with 17 variants that can be grouped like this:

- Keyboard: Key, HoldKey, Type
- Pointer: CursorPosition, MouseMove, LeftMouseDown, LeftMouseUp
- Clicks: LeftClick, LeftClickDrag, RightClick, MiddleClick, DoubleClick, TripleClick
- Others: Scroll, Wait, Screenshot, Zoom

Every type name follows the pattern of `ComputerKeyToolUseBlock`: `Computer`, then the action, then `ToolUseBlock`. TripleClick is `ComputerTripleClickToolUseBlock`, and Zoom is `ComputerZoomToolUseBlock`. Hana opens 17 tickets, one handler per variant, so that the harness covers the whole union.